A session in Claude Managed Agents (beta) is a stateful resource, and its transcript persists until you delete it. Event deltas, the feature that previews an agent's response text on a session's stream while the model generates it, are not eligible for Zero Data Retention (ZDR). There is one exception to that status: self-hosted Managed Agents under Legacy ZDR.